**Image count changes the per-image limit**

How many images a request contains affects how strictly the Claude API limits each of them: above 20 in one request, a tighter limit holds for each image. Long desktop automation runs can reach that number. This matters when you size `screenshot` and `zoom` output in a subclass of `BetaAbstractComputerToolset20260801`, the beta computer toolset class in Anthropic's Python and TypeScript SDKs. An image that breaks the limit is rejected, which ends the run.